**Quick sanity check from someone new: I typed `"permission_policy": "auto"` for my Claude Managed Agents agent, and I take "auto" to mean I'm never asked about anything. Correct?**

Both parts need fixing. `permission_policy` is an object with a `type` field, not a bare string, and in the `agent_toolset_20260401` entry it goes inside `default_config`:

```json
"default_config": { "permission_policy": { "type": "auto" } }
```

As for the meaning, `auto` does not remove approvals. A tool call can still pause and wait for your decision, so your code needs a plan for that moment. If the run is unattended, the safe answer is `deny`. A loop that replies `allow` to each paused call is never appropriate. This shape applies to the Managed Agents beta, `managed-agents-2026-04-01`, when the agent is created through `POST /v1/agents`.